A bioinformatician on her company's Team plan has a personal access key for a database website that one of her Claude Science plugins queries. She would like Claude to use it when it sends requests there.

Claude Science, a set of plugins in Claude, lets her save her own API key for a site that a plugin uses. On Team and Enterprise plans, an Owner has to act first. The Owner opens **Organization settings > Capabilities** and turns on the **API keys for plugins** toggle. If the site is still waiting to be allowed, which happens when a plugin update adds a new site, the Owner also allows it there by selecting **Review** on the notice about new resources and then **Allow sites** (or **Allow site**). After that, she can save her key under **Credentials** in **Settings > Capabilities**.